**Telling Zoom meeting users apart by their breakout room roles**

Data, the role that reads breakout room info, is common to every typical combination in the Zoom Windows Meeting SDK, so the other roles mark the difference. A user with Attendee beside Data is usually a regular participant. Admin beside Data is the usual set for a co-host, and Creator together with Admin and Data is the usual set for the host. The Zoom plugin in Anthropic's knowledge-work-plugins repository describes these pairings in its breakout rooms example.